Results for a Claude-powered aquarium-care assistant are ready, and the developer wants one snippet that builds the report without changing folders.

With the Claude API skill, two base paths are involved. Report scripts are relative to the skill's base directory, while the flow directory `.claude/hillclimb/<flow>/` is relative to the project. He stays in the project and spells out the base directory instead of using `cd`:

```bash
R="<base directory>/shared/evals/report"
B="$R/build-report.mjs"; [ -f "$B" ] || B="$R/build-report-lite.mjs"
node "$B" .claude/hillclimb/<flow>/
```

`<base directory>` is the "Base directory for this skill" shown when the skill loaded. The second line picks the full builder if it exists there and falls back to the lite one. `bun` can replace `node` if that is what is on PATH.